A meeting-notes tool starts its instructions to Claude with the line "Current time: ..." followed by pages of formatting rules. The developer marked the end of those rules for reuse and can't see why the mark has no effect, since the rules themselves never change.

In Claude API prompt caching, stable content must physically precede volatile content in the rendered prompt. The cache matches from the start of the prompt, and the timestamp interpolated into the system prompt header differs between requests. Everything after it is uncacheable, regardless of where `cache_control` markers are placed.

The developer takes the time out of the header so that the system prompt holds only the fixed rules:

```json
"system": [
  {"type": "text", "text": "<formatting rules>", "cache_control": {"type": "ephemeral"}}
]
```

The timestamp is then dropped or moved to the very end of the prompt.